When `cache_creation_input_tokens`, the Claude API count of tokens written to the prompt cache, approaches the size of the whole conversation on each request, the loop is rewriting where it should be reading. One explanation is a prefix being rewritten upstream of the breakpoint. Two others cannot be localized by payload diffing or cache diagnostics. One is server-side stripping of prior-turn thinking blocks, on models that strip them with thinking enabled. The other is the 20-block lookback window, exceeded when one turn appends more than 20 positions. Rule these two out first, using the model and the turn shape.